**Where a `compaction` block must go (Claude Messages API)**

In the Claude Messages API, a `compaction` block has to come first in the conversation, ahead of every other block, and it cannot sit inside a `system` message. A request that puts some other block before it, or that places it in a `system` message, fails with HTTP 400. The API reports both placement mistakes under one code:

```
error_code: "compaction_block_misplaced"
```